A real-estate listing tool streams property descriptions as its agent writes them. The developer notices that the live fragments never show up in history and concludes that old sessions leave nothing behind, so he skips writing any cleanup job.

That conclusion is wrong for Claude Managed Agents (beta). The fragments are event deltas, and those preview events indeed aren't persisted. Sessions, however, are stateful resources, and their transcripts persist until you delete them.

Managed Agents, event deltas included, is not eligible for zero data retention (ZDR). One exception exists: self-hosted Managed Agents under Legacy ZDR. Opting in to previews with `event_deltas[]` has no bearing on that status. If the developer wants drafts for sold properties gone, he has to delete them, because the transcripts otherwise remain.